**Letting analysts work from one template without handing over control**

A finance team may want its financial planning and analysis (FP&A) analysts on the same template, mapping, and threshold in Claude. Sharing the project does that, on Team or Enterprise plans. Since anyone with editing rights can alter who has access, most people should get Can view, with Can edit kept for the owners of the files. Both levels let a person open the files in the project, so material such as payroll detail that recipients shouldn't see must stay out of it.